**Welcome note to a new teammate: your first streaming call to Claude**

Your first task is a small terminal tool that shows Claude's answer while it is being written. At the HTTP level, this means adding `"stream": true` to the request that creates a Message. The Claude Messages API then returns the response incrementally as server-sent events, with deltas for text, tool use and thinking.

In the Anthropic Python SDK you can skip the raw events and loop over the text:

```python
client = anthropic.Anthropic()

with client.messages.stream(
    max_tokens=1024,
    messages=[{"role": "user", "content": "Hello"}],
    model="claude-opus-5-6",
) as stream:
    for text in stream.text_stream:
        print(text, end="", flush=True)
```

The code above is synchronous, and the Python SDK allows async streams too. Python and TypeScript both offer multiple ways of streaming. If you later work in our TypeScript or Ruby code, the call is still `.stream()`. What differs is how you get the complete `Message`: `stream.get_final_message()` in Python, `stream.finalMessage()` in TypeScript and `stream.accumulated_message` in Ruby.

You may swap the `model` value for any other model that supports streaming:

- Haiku: `claude-haiku-5-5`, `claude-haiku-4-5-20251001`
- Sonnet: `claude-sonnet-5-6`, `claude-sonnet-5-5`, `claude-sonnet-5`, `claude-sonnet-4-6`
- Opus: `claude-opus-5-6`, `claude-opus-5-5`, `claude-opus-5`, `claude-opus-4-8`, `claude-opus-4-7`, `claude-opus-4-6`, `claude-opus-4-5-20251101`
- Fable: `claude-fable-5-2`, `claude-fable-5-1`, `claude-fable-5`
- Mythos: `claude-mythos-5-2`, `claude-mythos-5-1`, `claude-mythos-5`, `claude-mythos-preview`